**Q: Why don't the OAuth scopes in my Claude Enterprise role's permissions match the scope strings I know? Almost all of them end in a hash.**

The server has encoded them, and that is expected. In the Claude API's List RBAC Role Permissions response (`GET /v1/organizations/rbac_roles/{rbac_role_id}/permissions`), the `scope` field of a `connector_scope` resource names the OAuth scope that the role may receive when tokens are minted for the connector. It follows the same encoding rule as a connector tool's `tool_name`: a scope containing characters outside `[a-zA-Z0-9_-]`, or colliding with a reserved form, appears in a stable `{prefix}_{32-hex}` form.

OAuth scopes routinely contain `:` and `/`, both outside that character set, so most scopes appear encoded. A direct string comparison against the original scope will miss those rows. The RBAC Roles API is limited to Claude Enterprise organizations.